**A conflict that comes with an ID**

A translation agency's tool got a server error while publishing a new glossary plugin, tried again, and was told that the name is in use. The tool currently treats this as proof that attempt one worked.

In the Plugins API on Claude Platform, `409 plugin_name_taken` on a resent Create a plugin request needs verifying. If the response has a `details.plugin_id`, get that plugin and test two things:

1. It is yours: its `created_by` is an `api_actor` with your key's `api_key_id`.
2. Its `created_at` is not earlier than your first attempt, allowing for a difference between your clock and the server's.

Go on with the plugin only when both hold. A plugin that the same key made last month passes the first test and fails the second, so it is not the result of this attempt.